**At what point can I tell my team the tunnel trial worked? Containers running seems too weak a signal.**

Running containers only cover the middle of the job. The quickstart for MCP tunnels on Claude Platform, a research preview feature that lets Claude call a private MCP server, ends in the Claude Console. Create a session with an agent whose MCP server entry points at your tunnel (Subdomain `echo`, Path `mcp`), then send this message:

> Use the hello tool to greet tunnel.

The finish line is two items in the session, in this order: a tool call, and then the result of that call. Once both appear, the tunnel is verified end to end, from Claude to the sample server that listens on no public port.